**Troubleshooting: `400 invalid_request_error` after adding the advisor tool**

*Symptom.* A Claude API request includes the beta advisor tool (`advisor_20260301`), a server-side tool through which one model gets strategic guidance from another, and the API returns `400 invalid_request_error`. Two documented causes relate to the choice of advisor model.

*First, confirm which model has which role.* The top-level `model` on the request is the executor, the model that generates most of the tokens. The `model` inside the tool definition is the advisor. Swapping the two values is worth ruling out, because it can put the stronger model in the executor's position.

*Cause 1: the advisor is less capable than the executor.* The API requires an advisor that matches or exceeds the executor in capability, and it rejects an invalid pair. For instance, `claude-sonnet-4-6` is a valid advisor for a `claude-haiku-4-5` executor, but it is not valid for a `claude-opus-4-8` executor. Fix this by choosing an advisor that is valid for your executor, such as `claude-opus-5-5` for `claude-opus-4-8`.

*Cause 2: the advisor requires data retention.* Some advisor models, Claude Opus 5.6 among them, have a data retention requirement. If the organization doesn't meet it, the request fails with the same 400 error even when the capability pairing is valid. The fix is to name Claude Opus 5.5 as the advisor:

```json
{
  "type": "advisor_20260301",
  "name": "advisor",
  "model": "claude-opus-5-5"
}
```

Since both causes share one status code and error type, check the pairing and the retention requirement separately.